Tool-loop flattening on the Claude API replaces an interactive loop of tool calls with one batch request whose inputs are pre-fetched. In the Anthropic cookbook's worked example, the flattened version ran at roughly half the cost of the interactive configuration. It is an architecture decision and not a parameter: it changes how the model reasons, and the flattened run held its pass rate less firmly.